# Spreadsheet audit: a cost model for Claude Fable 5.2 with three mistakes

An engineer copied last quarter's Claude Fable 5.1 forecast for an agentic coding product and renamed it for Claude Fable 5.2. All prices are USD per million tokens (MTok).

| Row | In the sheet | Correct |
| --- | --- | --- |
| Base input | $10 | $8 |
| Output | $50 | $40 |
| 5-minute cache write | $10 | $10 |
| 1-hour cache write | $16 | $16 |
| Cache read | $8 | $0.20 |
| Batch input / output | $4 / $20 | $4 / $20 |
| Fast mode input / output | $16 / $80 | $16 / $80 |

**Mistake 1: stale base prices.** $10 and $50 are what Claude Fable 5.1 and Claude Mythos 5.1 charge. Claude Fable 5.2 costs $8 and $40. Claude Mythos 5.2 has identical prices, so one sheet covers both models.

**Mistake 2: cache reads at the full input price.** A prompt cache read, whether a hit or a refresh, costs 0.025 times base input on Claude Fable 5.2 and Claude Mythos 5.2. That multiplier matches the one on Claude Fable 5.1 and Claude Mythos 5.1. For 300 million cached tokens read, the sheet predicted $2,400, and the real figure is $60. The cache read price differs by model, so the $0.20 cell shouldn't be pasted into another model's tab.

**Mistake 3: no allowance for subagents.** The forecast counted only the main agent's tokens. Subagents, the helpers that the model delegates work to, can account for a large part of a session's cost. How much Claude Fable 5.2 delegates depends on the harness and the tasks, and in an agentic coding product whose prompts invite delegation it does so readily.

The cache write, batch processing, and fast mode rows needed no correction.